**Finding, copying and deleting files, and creating folders, from Claude**

Four everyday actions on a Files.com site each have a matching tool name: finding a file matches `Find_File`, copying one matches `Copy_File`, deleting one matches `Delete_File`, and creating a folder matches `Create_Folder`. All four are among the tools shown in the Claude marketplace listing for the Files.com MCP connector, the integration that links Claude to that site.